A pharmacy-locator app has a Terraform-style pipeline that should define which CI jobs may reach Claude without stored secrets. The pipeline holds the team's Admin API key, yet even a plain listing of machine identities is refused.

Those objects belong to Workload Identity Federation (WIF), and the Claude Admin API's WIF endpoints for service accounts, federation issuers and federation rules do not accept Admin API keys, for reads or writes. They take an OAuth bearer token with the `org:admin` scope. One way to get it is the `ant` CLI:

```bash
unset ANTHROPIC_API_KEY
ant auth login --profile admin --admin
export ANTHROPIC_AUTH_TOKEN=$(ant auth print-credentials \
  --profile admin --access-token)
```

This sign-in also makes `admin` the CLI's active profile in other shells until it is switched back. The token has a limit: an OAuth caller can create or modify only rules whose `oauth_scope` is `workspace:developer` or `workspace:inference`.